**Runbook: the monthly expense workbook job**

This job has Claude (`claude-opus-5-6`) turn an expense export into an Excel workbook. It uses the Python SDK, the Claude Messages API and `xlsx`, the pre-built Agent Skill for Excel. Agent Skills are folders of instructions, scripts and resources that run in the code execution environment.

**Supply the input.** Upload the export with the Files API. Then reference the uploaded file in the Messages API request with a container upload block, which is how a Skill receives files to work on.

**Run the Skill.** The request needs these two arguments together, because Skills require the code execution tool:

```python
container={"skills": [{"type": "anthropic", "skill_id": "xlsx", "version": "latest"}]},
tools=[{"type": "code_execution_20250825", "name": "code_execution"}],
```

The response reports a `file_id` for the workbook inside a code-execution tool result block.

**Inspect and save the result.** The metadata includes `filename` and `size_bytes`, which are useful for the job log.

```python
file_info = client.files.retrieve_metadata(file_id=file_id)
print(f"Filename: {file_info.filename}, Size: {file_info.size_bytes} bytes")

file_content = client.files.download(file_id=file_id)
file_content.write_to_file(file_info.filename)
```

**Review what is stored.** Iterating `client.files.list()` goes through all files, so the output is not limited to this month's workbook. Each entry has a `filename` and a `created_at` value.

```python
for file in client.files.list():
    print(f"{file.filename} - {file.created_at}")
```

**Clean up.** Once the local copy is confirmed and the stored one is no longer wanted, remove it by ID:

```python
client.files.delete(file_id=file_id)
```